**Where a built-in MCP server runs in Claude Desktop on 3P**

A built-in MCP server, one that ships inside Claude Desktop on third-party (3P) deployments, runs as a local process on the user's device. It calls the data provider, such as Microsoft Graph or GitHub, from that same device, so neither data nor tokens pass through Anthropic's infrastructure. The content does not stay on the device entirely, however: whatever Claude reads through the server becomes part of the conversation, and the conversation goes to the organization's inference provider.